**Q: Which early Claude Desktop admin keys covered MCP servers, tools, folders and network access?**

The baseline managed configuration, listed under Claude Desktop v1.3036.0 (2026-04-16), included six such MDM keys for plist or registry deployment. Two were booleans: `isLocalDevMcpEnabled` allowed user-added MCP servers, and `isClaudeCodeForDesktopEnabled` allowed the Claude Code tab. Four were arrays: `managedMcpServers` for managed MCP servers, `disabledBuiltinTools` for disabled built-in tools, `allowedWorkspaceFolders` for allowed workspace folders, and `coworkEgressAllowedHosts` for allowed egress hosts.

One of them behaved differently later. In v20.24353.0 (2027-01-05), `isLocalDevMcpEnabled` changed so that under `false`, local MCP servers of plugins that you require or install for all users started in Code sessions, unless `allowedPluginMcpServers` was set.